**Which imports and which client call go with a class-based tool?**

*Anthropic Java SDK. I want to hand Claude my `GetWeather` tool class and send one request.*

Use the beta Messages types. `MessageCreateParams.Builder.addTool(Class<T>)` is a method on the builder of the beta `MessageCreateParams` class, which sits in the package `com.anthropic.models.beta.messages`. Pass it the class literal, build the parameters, and send them with `client.beta().messages().create(...)`. The response type is `BetaMessage`.

```java
import com.anthropic.client.AnthropicClient;
import com.anthropic.client.okhttp.AnthropicOkHttpClient;
import com.anthropic.models.beta.messages.*;
import com.anthropic.models.messages.Model;

AnthropicClient client = AnthropicOkHttpClient.fromEnv();

MessageCreateParams.Builder builder = MessageCreateParams.builder()
    .model(Model.CLAUDE_OPUS_5_6)
    .maxTokens(2048)
    .addTool(GetWeather.class)
    .addUserMessage("How warm is it in Dallas?");

BetaMessage response = client.beta().messages().create(builder.build());
```

In this example, `Model` is imported from `com.anthropic.models.messages`, while the request and response classes come from the beta package.